**Q: Need budget numbers. How many tokens do the oncall-kit's jobs use?**

Anthropic's oncall-kit gives rough anchors in `templates/routines.md` for the standing work Claude does in an incident channel:

- A single triage: about 30–100k tokens. A page-severity triage with parallel fan-out can be several times that.
- The weekly handoff: about 50–150k tokens.
- A quiet week: about one handoff.
- The optional weather report: about 2–5k tokens per full cycle and ~0.3k per early exit. A quiet day is a handful of full cycles.

The kit calls these figures model- and stack-dependent and says to treat them as order-of-magnitude. It tells teams to measure during the pilot, which is what the spend limit is for, and to convert tokens to money at the model's current pricing.